The 4D workflow (Delegation, Description, Discernment, Diligence) in Claude Academy's AI Fluency for K-12 Educators course keeps the educator in the driver's seat. That position involves four activities: deciding what AI touches, shaping how it responds, evaluating what comes back, and taking full ownership of the final output. The video in the lesson "Tying it all together" demonstrates an educator working this way.